**Rendering video through bash without blocking**

*My `claude-opus-5-6` agent starts ten-minute renders with Anthropic's bash tool. Can I reply "running" and deliver the output afterwards?*

Not for a bash call. Async tools on the Messages API let you answer with a `tool_result` whose `status` is `"running"` and send the outcome later, but calls to Anthropic-schema client tools are excluded. Examples are the bash, text editor, memory and computer use tools. Give the slow command its own custom tool:

```json
{
  "name": "render_video",
  "description": "Render one project. A render takes minutes.",
  "input_schema": { "type": "object", "properties": { "project": { "type": "string" } }, "required": ["project"] }
}
```

Calls to `render_video` can then be async, provided that `tools` also declares the wait tool, `{ "type": "wait_20261101", "name": "wait" }`.